**I've got the Zoom credentials sorted for my Phone app. Are there any general runtime variables I should expect too? We might use NextAuth, haven't decided yet.**

The Zoom Phone environment variable reference in the partner-built Zoom plugin for Claude lists four common runtime keys, separately from its table of Zoom-specific `.env` keys. Two of them, `PORT` and `NODE_ENV`, appear without any condition. The other two, `NEXTAUTH_URL` and `NEXTAUTH_SECRET`, are each marked "if using NextAuth". Your decision therefore determines the list: with NextAuth, expect all four keys, and without it, only `PORT` and `NODE_ENV` apply.